A property manager has years of tenant mail and worries that a broad search will come back as a long, unreadable dump. In Anthropic's email-agent demo, from the repository anthropics/claude-agent-sdk-demos, the file `email-agent/agent/CLAUDE.MD` gives the agent output formatting guidelines for presenting email results.

The agent is told to use markdown formatting for readability and to put important information, such as subjects and senders, in bold. It is also told to limit output to a reasonable amount, which the guide puts at 20-50 emails, and to include relevant metadata: date, sender and attachments. For the property manager, the guidelines call for a list bounded at that size, with subjects and senders easy to spot and with dates and attachments noted. These are instructions for a demo that Anthropic intends for local development only, on a personal machine.